**OS identity broker skipped during local Microsoft 365 connector sign-in**

The OS identity broker shows a system account picker when a user signs in to the local Microsoft 365 connector in Claude Desktop on 3P. If a managed device opens the browser where the broker was expected, the causes depend on the platform. On macOS, Company Portal is not installed, the SSO configuration profile is not deployed, or the broker redirect URI is not registered. On Windows, the device is not Entra-joined or Entra-registered, or the `microsoftAuthBroker` configuration key is set to `disabled`. Re-check the brokered sign-in requirements.